**Settings > Usage in Claude**

Settings > Usage, found at claude.ai/settings/usage, is the page in Claude for checking your usage limits. Under "Current session" it shows how much of the five-hour limit you have used and how much time remains in that period. The same page also shows your next weekly reset time, the fixed point each week when your weekly limits start over.